**Paused turns are reported among the successes**

A request that paused shows up with the successful results of a Message Batch, so the result status alone can't distinguish it from a finished turn. With the Claude API's Resumable Messages beta, the test has three parts: the result is `succeeded`, its message has a `resumption` entry (C#, Go: `Resumption`), and that entry's `type` is `available`. When all three hold, the value to send back is in `token` (C#, Go: `Token`). The entry lives in `stop_details`, called `stopDetails` in Java and PHP and `StopDetails` in C# and Go.